**Does the text Claude exchanges with connectors always sit inline in the conversation, or is there somewhere else I should look in a Compliance API transcript?**

It depends on the organization. In some, Claude can pass connector text through a file instead of writing it in the conversation. A remote (cloud) session transcript then normally adds that text as extra `text` entries at the end of the `tool_result` block, each opening with a header line:

- `[Text from file sha256:<hash>:<path>]` introduces text that was sent to a connector.
- `[Text from file <path>]` introduces a connector result that was saved to a file.

So read tool results in addition to tool inputs. The entries can be missing, and local session transcripts (sessions on users' machines) don't include them. These endpoints are for Claude Enterprise organizations.